Tracking todos by ID in the TypeScript Claude Agent SDK takes both the calls and their results, and these come from opposite sides of the `query()` stream. Calls such as `TaskCreate` and `TaskUpdate` are `tool_use` blocks in messages of type `"assistant"`. Results, including a new task's assigned ID, are `tool_result` blocks in messages of type `"user"`, read together with `message.tool_use_result` after an `Array.isArray` check on the content. This fragment belongs inside the message loop.

```typescript
if (message.type === "assistant") {
  for (const block of message.message.content) {
    if (block.type === "tool_use") console.log(block.name, block.input);
  }
} else if (message.type === "user" && Array.isArray(message.message.content)) {
  for (const block of message.message.content) {
    if (block.type === "tool_result") console.log(block.tool_use_id, message.tool_use_result);
  }
}
```